Hiro, an IT administrator with the Claude Tag Admin permission, wants Claude to follow the same reusable instructions in every Slack channel. Visiting each channel's settings in turn would take all afternoon.

Claude Tag can add a plugin, a packaged set of skills, or a single skill for all of Slack at once. In **Organization settings > Claude Tag**:

1. Under **Claude's access**, select the **Skills and plugins** tab.
2. Click **Add**.
3. Pick the plugin or skill and click **Add**.

A month later, Hiro decides only a few teams should have it. He opens the item's page from the same **Skills and plugins** tab and uses **Assign access** to limit where it applies. Adding or removing plugins and skills affects new threads only, and a running thread keeps the set it began with.